**Worked Example: Filling a Sketch Design with Data Using Claude**

Suppose that a designer has a Sketch document whose screens still contain placeholders, and she wants Claude's help in making them look realistic. The Sketch listing on the Claude marketplace describes the pieces she needs. They rest on Sketch's MCP server, the part of the Sketch Mac app that Claude connects to, which is built in to the app and runs locally on her device with any open document.

She begins by starting the server. After checking that Sketch is running, she opens the document with the placeholder screens. She then presses **S**, which opens the command bar, types "MCP" and selects "Start MCP Server".

Her next decision concerns the content. According to the listing, the server supports two approaches to placeholders: Claude can replace them with lifelike data, or it can pull from real data sets. For a first pass she asks Claude for lifelike data, and she keeps the real-data option for a later round.

With the screens filled in, she wants to see whether the design could be arranged differently. The listing says that users can expand and iterate on existing designs with Claude, so she asks Claude to generate an alternative flow from the screens she already has and to try out a new direction.